When an application on the Claude API needs 1M tokens of context and up to 128K output tokens from an older Sonnet model, two base price levels exist. The rate of $3 per million input tokens and $15 per million output tokens applies to Claude Sonnet 4.6, and the rate of $2 and $10 applies to both Claude Sonnet 5 and Claude Sonnet 5.5. A still lower price of $1 input and $5 output comes with only 200K tokens of context and 64K tokens of output, which are the limits of Claude Haiku 4.5.